**Auto mode keeps flagging our nightly-reset staging deploys, which are harmless. Do I need to write some glob pattern, or approve forever?**

Neither. Claude Code's auto mode relies on a classifier model to judge actions, and you can tell it about your setup in plain English sentences instead of patterns. Two lists do the job: `autoMode.allow` is where you add the routine action, and `autoMode.environment` is where you describe infrastructure you trust, such as your source control organization or internal domains.

Run `/auto-mode-setup` to have the `environment` part drafted from your project and recent sessions. Two requirements apply: the `autoMode` block must go in `~/.claude/settings.json`, since project settings are ignored for it, and each list you set should retain its `"$defaults"` entry so the built-in rules aren't replaced.